**Giving one agent a very large toolset**

An internal assistant built on the Claude API might need to reach several hundred tools while any single user message uses only a few. Placing all the definitions in the context window at the outset is avoidable. A Claude 4.5 or later model can look up candidates by a tool's name or description, or by the names and descriptions of its arguments, and pull in just what fits the task. The feature providing this is the tool search tool, whose status is stable and which scales to thousands of tools.